**Operating mod controls above the Claude Code prompt**

Once keyboard focus is in the band of mod controls above Claude Code's prompt, Tab steps forward between controls (`abovePrompt:next`) and Shift+Tab steps back (`abovePrompt:previous`). Inside a focused select, Down and Up change the highlighted option through `abovePrompt:highlightNext` and `abovePrompt:highlightPrevious`. Enter depends on what is focused: it presses a button, submits an input field, or picks a select's highlighted option, all under the name `abovePrompt:press`. Escape sends focus back to the prompt, and its action is `abovePrompt:leave`.